**Q: Am I right that the gains from Claude prompt caching vary a lot by workload, rather than being one fixed percentage?**

Yes, and Anthropic's prompt caching announcement shows it. Prompt caching caches frequently used context between API calls, and Anthropic reported latency as time to first token.

Many-shot prompting, where the prompt holds many examples, was measured with a 10,000-token prompt. Time to first token went from 1.6s to 1.1s (-31%), and cost fell by 86%.

A 10-turn conversation with a long system prompt went from about 10s to about 2.5s (-75%), and cost fell by 53%.

The many-shot case therefore had the larger cost reduction and the smaller latency reduction, while the multi-turn conversation showed the reverse.